**Finding the exact words Claude relied on**

To see precisely which words of a provided document support part of Claude's answer, an application reads them from the citation attached to the response. This requires the citations feature to be enabled on the document block, as it can be for Claude on Google Cloud's Vertex AI. The citation field carrying those exact words is named `cited_text`.